When Sofia's Azure admin deployed Claude in Microsoft Foundry, he gave each deployment a name that followed the team's own convention. Sofia, who configures the Claude apps gateway, notices that those names look nothing like the standard model IDs, such as `claude-haiku-4-5`, that clients send.

This is how Microsoft Foundry works: it uses deployment names chosen by an administrator instead of canonical model IDs. A `foundry` upstream, the `gateway.yaml` entry that sends model requests to Microsoft Foundry, therefore needs a translation table. Sofia adds the top-level `models:` block, the gateway's admin-curated model list with per-upstream IDs, and maps each canonical model ID to the matching deployment name. In a `models:` entry, `id` holds the model's ID and the `upstream_model` map holds the ID to use per upstream. She asks the admin for the exact deployment names first.